**How much is Claude Pro per month? Tax included?**

In the US, the Claude Pro plan costs $20 per month. Elsewhere, the price appears in your local currency where that is supported, and monthly pricing varies by region, so don't assume it is the same everywhere.

Tax handling depends on the region too. Some regions include applicable taxes in the displayed price, while others add tax at checkout. In the second case the total you pay can be higher than the number you first saw. Price and plans are subject to change at Anthropic's discretion.